**Q: Gadget Flow plugin: max five products in one side-by-side comparison, right? And on what criteria?**

Yes, five is the upper end. The compare-gadgets skill, one of four skills in the Gadget Flow plugin for Claude, compares two to five Gadget Flow products side by side. Its marketplace description names five points of comparison: price, availability, brand, site score and specifications. The skill is meant for moments when a person asks to compare gadgets, asks "which is better", or phrases a request as "X vs Y". A shopper torn between three products on Gadget Flow, for example, falls within the range that compare-gadgets covers.